Between meetings, team lead Fatima gets about ten seconds to check on eight jobs she gave Claude. Opening each transcript to learn whether it succeeded takes too long.

Claude Code's agent view, a research preview screen opened with `claude agents`, starts every row with an icon. Its color and animation report the session's state:

| Icon | State | Meaning |
| :- | :- | :- |
| Animated | Working | Claude is running tools or generating a response |
| Yellow | Needs input | Claude is waiting on you |
| Dimmed | Idle | Nothing to do, ready for the next prompt |
| Green | Completed | The task finished successfully |
| Red | Failed | The task ended with an error |
| Grey | Stopped | The session was stopped |

Fatima answers the yellow rows, investigates the red ones, and leaves the animated ones to keep working.